Does a Java client for the Claude API need HTTPS or SSL configuration in its builder chain? For most applications on the Anthropic Java SDK it doesn't, and a plain build keeps the system defaults:

```java
AnthropicClient client = AnthropicOkHttpClient.builder()
    .fromEnv()
    .build();
```

Staying with the defaults matters because they contain special optimizations that may be lost once the implementations are modified. The builder methods that modify them, and that most code should leave uncalled, are `sslSocketFactory()`, `trustManager()` and `hostnameVerifier()`.